The maker of a knitting-pattern app for iPhone and Mac has scrambled her Claude API key into the app's binary and hopes nobody digs it out. Her only other idea is a relay server, which she doesn't want to maintain.

App Attest removes both. Each installation uses Apple's App Attest service to prove that it is a genuine, unmodified build of the app she registered in the Claude Console. Anthropic then gives the device a short-lived access token, and the app calls Claude directly. No API key ships in the app, no proxy has to be operated, and usage is billed to her workspace.

The method is available only when requests go to the Claude API at `api.anthropic.com`. Apps use it through the Claude for Foundation Models Swift package, which is in beta, requires the OS 27 betas, and might change its APIs during the beta.